Claude Desktop crashed on Oyelaran's laptop during a long refactor on a Linux server. After the app launched again, the refactor resumed although he never opened that conversation.

This happens in SSH remote sessions, where the Claude Code engine runs on the host. When Claude Desktop 6.6395.0 or later launches after anything but an ordinary quit by the user, such as a crash or an update, it can continue an interrupted turn (Claude's work until it finishes responding) on a Linux host, even if nobody opens the session. These conditions, among others, must all hold:

* Claude Desktop confirms that the old engine has ended and finds nothing it started still running on the host.
* The host's launcher didn't start the session.
* The turn first stopped less than 24 hours ago, and Claude Desktop has continued it fewer than three times.